**Where do I read a Research report if no artifact lists it?**

*Our viewer for Compliance API chats renders long documents from `artifacts`. For one answer produced with Claude's Research feature, that panel is blank. Is there another endpoint to call?*

No further call is needed for that text. A report from Claude's Research feature can be missing from a message's `artifacts` array, and in that case its text is in the same message's `content`. You already received it in the Get chat messages response.

Have the viewer render `content` for every assistant message, whether `artifacts` has entries or is `null`. This applies to claude.ai chats in Claude Enterprise organizations, read with a Compliance Access Key that has the `read:compliance_user_data` scope.